**Debugging a Claude Skills request that produced no document**

Sometimes a beta Claude API request that loads a skill returns nothing to download. One question is whether the prompt really called for a file at all. The response deserves a look too: its text may contain error messages, and its content shows whether the skill was loaded. On the request side, the code execution tool (`code_execution_20250825`) has to be present. The Claude Cookbook's Skills introduction, a Python notebook from October 2025, lists these checks under the message "No files found in response".